**Sharing a personal environment in Claude Code on the web**

Admins became able to make a personal environment available to their organization in Claude Code on the web as of September 18, 2026, with Claude Code 2.1.277. Choosing an environment changed too for Team and Enterprise plans, where the environment picker was divided into two sections, one named Personal and the other Organization.